**`chat_cowork_unified_metrics` under the November 20, 2026 rule**

`chat_cowork_unified_metrics`, in the List User Activity endpoint of the Claude Enterprise Analytics API, holds the objects `chat` and `sessions`. Under the November 20, 2026 rule, a session began at Claude's first successful Bash command, file creation, or file edit of a UTC day. Messages counted in `chat` before that point and in `sessions` after it. Tool actions and file edits counted in `sessions` during the session. Either object's `message_count` could be higher or lower, as could `action_count` and `file_edit_count`. `sessions.distinct_session_count` could be higher, or lower for some users.